**Tool input on Claude Sonnet 5.6**

Tool input means the arguments that the model supplies in a tool call. Claude Sonnet 5.6 can escape these arguments differently from Claude Sonnet 4.5, Claude Sonnet 4 and Claude Haiku 4.5, so Messages API code should read them with a standard JSON parser. Migrating from Claude Sonnet 4 brings one more difference: string values keep their trailing newlines on Claude Sonnet 5.6. Check any code that needs an exact match on such strings.